**Which thinking modes does `block_binding` go with?**

*New to the Claude API. I spotted this field inside `thinking` and can't tell where it's allowed.*

It pairs with two of the four `thinking.type` values in the Claude Messages API: `"adaptive"`, where Claude determines whether and how much to think, and `"enabled"`, the deprecated extended thinking mode with a token budget. The other two types, `"disabled"` and `"between_tools"`, take no additional fields, so `block_binding` has no place beside them.

The field is one piece of the preserved thinking feature. It is gated separately from the rest of `thinking`: although thinking itself is stable, a request that sets `block_binding` needs the `thinking-binding-controls-2026-08-01` beta.